**Q: Anthropic's IPv6 range? Need it in CIDR form.**

The range is `2607:6bc0::/48`. That value appears in the evaluation answers of the Claude Cookbook retrieval augmented generation (RAG) guide, published July 2, 2024. The guide tests a RAG pipeline on 100 questions about the Claude documentation, and one of them concerned Anthropic's IPv6 address range. In the recorded Basic RAG run, the answer generated by Claude 3 Haiku gave `2607:6bc0::/48`, and the judge, Claude 3.5 Sonnet, found it identical to the reference answer and marked it correct. The figure reflects the documentation used as that guide's knowledge base.